**Q: First step in the anthropics/healthcare procedure-coding skill?**

Step 1 is abstraction. The procedure-coding skill tells Claude to read the encounter's documentation and list each distinct billable service that was performed at that encounter. It organizes the work into six categories:

1. Evaluation and management, meaning the visit itself
2. Ancillary services that ride alongside the visit
3. Procedures and surgery
4. Laboratory and pathology
5. Imaging
6. Medicine services

Code lookup comes afterward, in Step 2, where each item on this list is searched for its CPT or HCPCS Level II code.